**Q: Will Claude for government tell me before credits expire? And does the date shown mean I can still spend that day?**

Yes to both, provided your organization can see the billing account's balance on the Billing page. When credits are due to expire within 30 days, an "Expiring next" line appears under the balance. It gives the amount that expires next and the last day you can use it, for example "$5,000.00 expires on Mar 31, 2027". In that example, March 31, 2027 is still a usable day. The date is in UTC, so the cutoff may fall at a different point in your local time. The balance shows only if you use self-managed seat tiers and either manage the account or are its only organization.